Five is the number of AWS managed IAM policies available for controlling who can use Claude Platform on AWS, Anthropic's Claude platform offered through an AWS account. A managed policy is one that AWS provides, as opposed to a custom policy that the customer writes. Three of the five are called `AnthropicReadOnlyAccess`, `AnthropicLimitedAccess`, and `AnthropicFullAccess`. A list that stops there is missing two entries: `AnthropicSelfHostedEnvironmentAccess` and `AnthropicInferenceAccess`.